**Q: Zoho Books plugin for Claude: invoice and expense tools?**

There are two for invoices and one for expenses. The Zoho Books plugin in the Claude marketplace lists `get_invoice` and `list_invoices` on the invoice side, and `get_expense` for expenses. All three names begin with a retrieval verb, either "get" or "list", and the listing shows no tool named for creating, updating or deleting an invoice or an expense. These tools belong to a plugin that connects MCP to Zoho Books for automated billing and finance workflows. Anthropic notes that it cannot verify that a developer's tools won't change, so the set may differ later.